The citations feature of Claude Platform, which returns the document passages that back up Claude's claims, is offered through the Messages API. It is not available in Managed Agents. For a developer, this means that a request for cited responses is a Messages API request, in which a `document` content block has citations enabled.